`MessageCreateParams` is the typed set of parameters for a Messages request in the Anthropic Rust SDK (beta). A value is produced by a chain that opens with `builder()`, calls one method for each parameter being set, and closes with `build()`:

```rust
let params = MessageCreateParams::builder()
    .model(Model::ClaudeOpus5_6)
    .max_tokens(1024)
    .messages([MessageParam::user("Hello, Claude")])
    .build();
```

This chain names the model, sets `max_tokens` to 1024 and supplies one user message for the Claude API. Should a required parameter be left out of the chain, the program does not compile.